Priya runs platform engineering for a logistics company and wants a dashboard tile showing how many coding sessions are alive on her own servers right now. She has been counting processes over SSH.

Her team uses Claude Code self-hosted environments, in public beta on Team and Enterprise plans. There a runner process executes Claude Code cloud sessions on the company's hosts, each session in its own child process. The runner's Prometheus counters already hold the answer. Spawning a child adds one to `sessions_started_total`. When that child exits, exactly one of `sessions_completed_total`, `sessions_failed_total` or `sessions_interrupted_total` goes up, depending on how the session ended.

Because every start is matched by a single ending, the number of session children currently running is:

```text
sessions_started_total
  - (sessions_completed_total + sessions_failed_total + sessions_interrupted_total)
```

The same four counters also let Priya sort finished sessions into clean endings, failures and operational stops.